**Q: I've been telling my team that all of Anthropic's built-in tools are hosted by Anthropic. A teammate disagrees. Who's right?**

Your teammate is right. The Anthropic-provided tools on the Claude API fall on different sides depending on where they execute. Client-side means that your harness runs the tool, and server-side means that it runs on Anthropic infrastructure.

| Where it executes | Tools |
| --- | --- |
| Client-side | Bash, text editor, memory |
| Server-side | Code execution, web search / fetch |
| Either | Computer use |

Only code execution and web search / fetch are always run by Anthropic. Bash, text editor and memory need your harness to execute them, and computer use can be deployed on either side.